**`match.subject_prefix`**

`match.subject_prefix` is the field of an Anthropic federation rule that matches the `sub` (subject) claim of the verified JWT. The comparison is exact unless the value ends with `*`, in which case it is a prefix match. The Anthropic Terraform provider's documentation for `anthropic_federation_rule` gives this example value, which has no trailing `*` and is therefore matched exactly:

```
repo:my-org/my-repo:ref:refs/heads/main
```